# How to prepare a card before paying for Claude

These checks address several common factors behind declined payments to Anthropic. They can be done before a Claude purchase or after a decline.

1. **Pick a credit card or a debit card.** Anthropic accepts both for all purchases. Do not plan on PayPal, Venmo or another third-party payment processor, because Anthropic does not accept them, and an attempt with an unsupported payment method will likely end in a decline.

2. **Look up the supported billing locations.** Review Anthropic's list to confirm that the card's billing address and the card's origin country are eligible for processing. Then make sure that the billing address matches the origin country.

3. **Compare the balance with the total.** The payment method has to have enough funds for the total amount of the purchase. If you do not know your account balance, ask your bank directly.

4. **Be ready to authenticate.** Some transactions require 3D Secure (3DS) verification, an authentication process that you need to complete successfully. You may have to enter a one-time password that is sent to your registered mobile device, or you may have to confirm the transaction through your bank's app or website. Keep the device nearby and be able to sign in to the bank's app or site. This step applies only when the transaction requires 3DS.

Passing these four checks does not rule out every decline. A billing address that differs from the bank's record, or a temporary technical issue, can also cause one.